Someone planning a project in Maryland might ask what funding is available, what applies to a particular parcel, what a published local plan says, and how a census tract compares with state and county medians. Four capability areas match those questions, in order: Find Funding, Site Feasibility, Community Plans, and Neighborhood Insights. Together they make up what Maryland Community Compass, the state's free neighborhood development data platform, covers.